**Self-test: Claude Mythos 5.2 and the rest of the lineup**

**1. A team without Anthropic verification wants the specifications of Claude Mythos 5.2. Which model matches them?**
Claude Fable 5.2, which is the same model with identical specifications and pricing. Mythos 5.2 is restricted to organizations verified through Anthropic's programs, such as the Cyber Verification Program.

**2. Does switching from Mythos 5.2 to Claude Opus 5.6 improve the latency rating?**
No. Both are rated moderate. The price falls from $8 / $40 to $4 / $20 per million input / output tokens. Claude Sonnet 5.6 ($2 / $10) is rated fast, and Claude Haiku 5.5 (from $0.10 / $0.50) is rated fastest. All four offer 1M context and 128K max output. Ratings are relative to the current lineup, and real latency depends on prompt length, output length and thinking effort.

**3. How can a team get quicker output while staying on Mythos 5.2?**
Fast mode speeds up output in Messages API requests, at premium pricing.

**4. Two Claude API requests omit the effort parameter, one to Mythos 5.2 and one to Sonnet 5.6. Is the comparison like for like?**
No. Mythos 5.2, like Fable 5.2, runs at `high` by default, with adaptive thinking (the model decides how much to think) always on. Sonnet 5.6, Opus 5.6 and Haiku 5.5 default to `medium`.

**5. What does it cost to cache a 500K-token prompt on Mythos 5.2 and read it once?**
A 5-minute cache write at $10 per million tokens costs $5. A 1-hour write at $16 costs $8. The read, at $0.20 per million tokens, adds $0.10.